A person can hand an AI specific tasks, work with it as a partner in thinking and doing, or set it up to act independently for them. Claude Academy's AI Fluency course treats these as three ways people engage with AI and gives each a name, in the same order: Automation, Augmentation and Agency.